**`aia-generation` on AIA versus PIA**

The `aia-generation` skill in Anthropic's ai-governance-legal plugin separates an AI impact assessment (AIA) from a privacy impact assessment (PIA). In its words, "A PIA asks whether personal data is handled lawfully. An AIA asks whether the AI system is designed and deployed responsibly." The skill adds that the two often need to happen in parallel and that they are not substitutes.